For weeks, Hana has maintained hand-written interfaces describing what comes back when her code-review agent runs a shell command or searches files. She derived them from logged results, and every so often a field turns up that she never modeled.

The TypeScript Agent SDK already publishes these shapes. Output types for the built-in Claude Code tools are exported from `@anthropic-ai/claude-agent-sdk/sdk-tools`, a subpath of the package installed with `npm install @anthropic-ai/claude-agent-sdk`. They represent the actual response data that each tool returns, so they can replace Hana's guesses:

```typescript
import type {
  BashOutput,
  GrepOutput,
} from "@anthropic-ai/claude-agent-sdk/sdk-tools";

function printShellResult(result: BashOutput) {
  console.log(result.stdout, result.stderr, result.interrupted);
}
```

Each type is named for its tool: `BashOutput` describes the `Bash` tool's response, and `AgentOutput` describes the result that the `Agent` tool returns from a subagent.